**Getting a server authorized to call Zoom**

Diego, a freelance developer, is writing a Node.js service for a language school that creates Zoom classes from the backend. He has an account ID, a client ID and a client secret, and he needs to turn them into something the API accepts.

The Node.js example in the partner-built Zoom plugin's REST + webhooks chaining guide exchanges them for an access token. It POSTs to `https://zoom.us/oauth/token` with two query parameters, `grant_type=account_credentials` and `account_id` from `ZOOM_ACCOUNT_ID`. An `Authorization: Basic` header carries the base64 encoding of `ZOOM_CLIENT_ID:ZOOM_CLIENT_SECRET`.

```js
const params = new URLSearchParams({
  grant_type: 'account_credentials',
  account_id: process.env.ZOOM_ACCOUNT_ID,
});

const basic = Buffer.from(`${process.env.ZOOM_CLIENT_ID}:${process.env.ZOOM_CLIENT_SECRET}`).toString('base64');
const res = await fetch(`https://zoom.us/oauth/token?${params}`, {
  method: 'POST',
  headers: { Authorization: `Basic ${basic}` },
});
```

A non-OK response makes the example throw `token_exchange_failed:` followed by the status code. On success, the token is in `access_token`.